**Supported extension targets in the Zoom Phone call handling API**

The Zoom Phone call handling API works on extensions, and its endpoint paths carry an `{extensionId}` segment, as in this one:

```
GET /phone/extension/{extensionId}/call_handling/settings
```

According to the phone skill reference in the Zoom Plugin, a partner-built Claude plugin for planning, building and debugging Zoom integrations, three kinds of extension target are supported: users, auto receptionists and call queues.